On Microsoft Foundry, code-filtered web search results depend on hosting: the deployment has to be hosted on Anthropic. On Google Cloud, the Claude Models offering has to be the Anthropic managed one. The Claude API and Claude Platform on AWS complete the list of places where Claude can filter search results with code before they reach its context window. This feature of the web search tool, present in `web_search_20260209` and later, is named dynamic filtering.